**Q: If I only want to change the storage settings on a Google Cloud project's data controls, must I resend the encryption settings so they don't get wiped?**

Resending them is unnecessary. The request body of the Claude API beta endpoint Update Google-Managed Project Data Controls has two optional parameters: `cmek`, the customer-managed encryption key control, and `storage`, the customer-owned storage control. You send `cmek`, `storage`, or both, and leaving one out keeps that control exactly as it is.

This body, sent to `POST /v1/organizations/providers/google/projects/{project_number}/data_controls`, turns storage off, which removes every region's bucket, and doesn't touch the encryption key control:

```json
{
  "storage": { "type": "disabled" }
}
```